Hana maintains a script that calls `claude -p` to sort incoming bug reports with her saved `/triage-issues` command. She wants that one multi-agent job cleared to start, without clearing every other such job.

Her command is a Claude Code dynamic workflow, a script that orchestrates many subagents (paid plans, API access and supported cloud platforms; turned on in `/config` on Pro). In `claude -p` and the Agent SDK no approval prompt appears, so a permission rule can approve the Workflow tool call instead. The form `Workflow(<name>)` approves a single saved workflow by name, so Hana adds this to her allow rules:

```text
Workflow(triage-issues)
```

To approve every workflow, she would add the bare tool name:

```text
Workflow
```

The call still goes through the session's normal permission evaluation, where deny rules and ask rules apply as well.